**One team's terminal sessions are missing our gateway-wide telemetry labels. Their policy sets `OTEL_RESOURCE_ATTRIBUTES`, and I expected that to be added on top. Isn't it?**

No, it replaces the labels. The Claude apps gateway delivers the labels from `telemetry.resource_attributes` by pushing `OTEL_RESOURCE_ATTRIBUTES` to connected clients. When a managed policy (managed settings assigned by identity provider group) sets `OTEL_RESOURCE_ATTRIBUTES` in its own `env` block, terminal sessions that the policy matches get the policy's value instead of the gateway's labels.

That explains the gap for that team. If those sessions should carry the labels defined in `gateway.yaml`, remove the variable from their policy's `env` block.